**Starting tools before the reply ends**

Suppose one Claude API reply contains three tool calls. The first call is complete while the others are still on their way, so an agent loop that waits for the whole reply leaves that tool idle. Launching each tool the moment its call comes in removes the idle time, and the practice is advised for replies that hold multiple calls. What makes it possible is streaming the request, which delivers the reply as a series of events.